**Going beyond a single search agent**

Higher accuracy and lower latency are both possible compared with the one-agent loop that the Claude Cookbook uses to reproduce DeepSearchQA and BrowseComp scores on the Messages API. The approach is to replace the lone agent with a team of N agents. A developer who has the single-agent harness working and wants to explore this can find it shown in the Async Multi-Agent Orchestration cookbook.